**Q: So I was scrolling back through my Claude Code session and spotted a line saying that a call was interrupted before returning a result. Do I have to do something about that, or can I leave it alone?**

That depends on whether you still want the output. The Claude Code message `This call was interrupted before it returned a result` means that the call was cut off and gave no result back.

If you still need that result, ask Claude to run the call again, for example with "Run that call again, I need the output." The rerun is only called for when the result still matters to your work.